Candidates in any time zone can be evaluated 24/7 by an AI interviewer that tests their technical skills in a dynamic conversation and then produces a comprehensive interview report. Anthropic's case study attributes these capabilities to the platform of recruiting company micro1, which runs on Claude. The same account credits the platform with consistent, unbiased assessments and an anxiety-free experience for the person being interviewed.